**Q: My ticket classifier began Claude's reply with an opening brace to coax out JSON with a category field. The model we're moving to refuses that. What replaces the trick?**

A: Structured outputs replace it. In the Claude Messages API, remove the prefill (that last `assistant` message holding the brace) so that `messages` ends with a `user` message. Then use structured outputs, set through `output_config.format`, which make the response follow the schema you supply.

For the category field, put an `enum` in the schema, such as `billing`, `bug`, and `other`. An `enum` limits the value to those fixed options. There is one exception: on Claude 5.5 and earlier models, capitalization isn't covered by that limit, so allow for case differences when your code compares the value.